**Finding out which files Claude blocked by label**

An Owner looking for a record of every file or email Claude blocked because of its Microsoft Purview label won't get one event per item from Claude. What can be traced is the setup of sensitivity label blocking (beta, Enterprise plans): a label being added or removed, and a Microsoft Entra tenant being connected or disconnected. Those actions appear in the organization's audit logs.